**Q: We already have a style guide somewhere, so I'm curious. What problem does Tribe AI say its Brand Voice plugin for Claude Cowork is meant to solve?**

The README's argument is that the brand knowledge that makes a company recognizable "rarely lives anywhere useful." It gives three places where that knowledge tends to end up: a deck from 2022, a Confluence page nobody has updated since the last rebrand, and the instincts of a few senior people who have been around long enough to just know. Tribe AI says this knowledge is exactly what gets lost when sales reps generate outreach with AI and new hires produce content in their first week. Brand Voice is offered as the response: it gathers the scattered materials and converts them into guidelines that AI-generated content is validated against.